# Check the reach of the silence before changing Claude Tag settings

When Claude stops replying in Slack, first see whether it still answers in other threads and channels. If it does, leave the settings alone, because the quiet thread is either muted or backed by a stuck session. If an entire channel or workspace has gone quiet, the likely place to look is the Claude Tag app's authorization or its configuration.